**Short version, please: what actually changed in `anthropic` 1.x for Python versus 0.x?**

Three categories cover it:

1. **Removals.** Surface that had been deprecated for a long time is gone. The Text Completions API (`completions.create`, `HUMAN_PROMPT`, `AI_PROMPT`, `max_tokens_to_sample`) and the `LegacyAPIResponse` class are examples.
2. **HTTP layer.** The SDK now runs on `httpx2`, a maintained fork of the `httpx` library that 0.x used.
3. **Interpreter floor.** Python 3.10 is the minimum supported version.

No method of the Anthropic Python SDK was restructured in 1.x, so code that avoids the removed pieces keeps its shape. Your review effort goes to uses of removed names, modules that pass `httpx` objects to the SDK, and any configuration that still declares Python 3.9.